**Telling whether a model ID validates returned thinking**

To learn whether editing conversation history can invalidate thinking blocks, a Claude Platform developer can look at the model ID in the request. In the Opus line, the affected IDs are `claude-opus-5-5` and `claude-opus-5-6`. Sonnet has `claude-sonnet-5-5` and `claude-sonnet-5-6`, and Haiku has `claude-haiku-5-5`. The Fable IDs are `claude-fable-5-1` and `claude-fable-5-2`, and the Mythos IDs are `claude-mythos-5-1` and `claude-mythos-5-2`. These nine are the models with preserved thinking, and they run the prefix check.